While modelling Zoom data for an internal tool, a backend developer at a logistics company needs to know which values describe a registered notification setup, and which one lets him check that an incoming message is authentic.

The partner-built Zoom plugin in Anthropic's knowledge-work-plugins repository gives a schema for the webhook subscription object in its subscriptions reference. It has three fields:

```json
{
  "notification_endpoint_url": "string (HTTPS URL)",
  "events": ["array of event type strings"],
  "secret_token": "string (for signature verification)"
}
```

`notification_endpoint_url` is a string holding the HTTPS URL that receives notifications. `events` is an array of event type strings such as `meeting.started` or `recording.completed`. The third field answers his authenticity question: `secret_token` is a string used for signature verification.